Every month, the developer of a code migration tool exports token counts to a spreadsheet, works out what each enterprise client consumed, and sends invoices. Most of those clients already have a Claude organization of their own.

Linked billing replaces the spreadsheet by letting customers pay for the product's Claude usage through their own Claude organization. The feature is in beta on the Claude API and is part of Claude Platform OAuth, so the developer first registers an OAuth app for the migration tool. Each client links its organization to that app a single time. From then on, the payer is a per-request decision: on every Claude API request, the developer chooses whether the tool's own organization or the client covers the cost. Because Claude Platform OAuth is prerelease software, its endpoints, parameters, and behavior can change during the beta.